**Cutting off one host and keeping the others**

Imagine three Docker Compose hosts serving a single Claude Enterprise MCP tunnel, each with its own install of the tunnel stack, and one of them is being retired. The aim is to revoke that host's token while the two remaining hosts stay connected. This works when the token belongs to the retiring host alone. For that reason, the best practice for a tunnel on several clusters or hosts is to give every install a separate connect token.